An interactive-fiction studio resends a large world bible with every player turn and serves it from the prompt cache. Choosing among Claude models, the developer ranks them by input price and assumes cached turns follow the same order.

They do not, because a cache read is billed as a share of the model's base input price, and the share varies:

- 2.5%: Claude Fable 5.1, Fable 5.2, Mythos 5.1, Mythos 5.2
- 5%: Claude Opus 5.5, Opus 5.6, Sonnet 5.5, Sonnet 5.6
- 10%: other models, including Claude Haiku 4.5

Per million tokens read, Claude Haiku 4.5 ($1 input) and Claude Sonnet 5.6 ($2 input) both cost $0.10. Claude Opus 5.6 ($4) and Claude Fable 5.2 ($8) both cost $0.20. The studio's comparison needs each model's own percentage, kept separate from cache write, uncached input and output prices.